**Q: I assumed that an MCP host can only verify skills that show up in the server's listing. Our catalog is huge and we only list part of it. Are the rest second-class?**

They are not. Under SEP-2640 (MCP Skills Extension, created 2026-04-23), a server MUST answer `skills/get` for every skill it serves, whether or not the skill appears in its `skills/list` result. A skill that a partial listing omits is still retrievable by URI.

The URI alone is already enough to read a skill. What `skills/get` adds is the skill's metadata and its digests, which are SHA-256 hashes of each file. With those, a host can verify a skill that never appeared in any listing, and can content-bind it, meaning that approval is tied to the `resources` set in the skill's entry.